**Finding, drafting and querying Notion content with a command**

To pull data from a Notion database while in Claude Code, a user runs the slash command `/notion-query-database`. For a draft of a new document, the command is `/notion-create-page`, and for locating content across the workspace it is `/notion-search`. These are examples of the slash commands that become usable after installing the Notion plugin for Claude Code.